**Q: With the TestDino plugin installed, if I just type "audit my tests", that starts the full TestDino audit, right?**

No. The plugin's `testdino-audit` skill treats a generic request for a review or an audit as an ordinary one, and it tells Claude to answer with a normal review in chat. The word "audit" alone is not enough. The TestDino audit flow, which runs through audit tools on the TestDino MCP server and submits a score and a markdown report, is reserved for explicit requests for a TestDino audit of Playwright test code. To get that flow, name TestDino in the request. The skill's closing reminders repeat the rule: "keep generic reviews as normal chat reviews".